**We have piles of call notes and meeting notes that never go anywhere. Can the Dragonboat plugin for Claude do anything with them?**

Its marketplace listing says it can. Under insights and feedback, the Dragonboat plugin is described as turning calls, meeting notes and other insights into intake, meaning structured items, with what the listing calls "semantic and ontology meaning." Once that intake exists, the listing describes three further steps: analyzing it, prioritizing it, and linking it to portfolio items. The path runs from a raw input such as a call or a note, to intake, to a prioritized item connected to the portfolio in Dragonboat.